`cache_creation_input_tokens` and `cache_read_input_tokens` are fields in the `usage` object of a Claude API response that count tokens written to and read from the prompt cache. They reveal a silent case: a prompt shorter than the model's minimum cacheable length is processed without caching, even when marked with `cache_control`, and the API returns no error. When both fields are 0, the prompt wasn't cached, and the likely cause is that it is too short. In Python, with `response` returned by `client.messages.create`, this line prints the usage:

```python
print(response.usage.model_dump_json())
```